A furniture retailer's weekly report should count how many of its product-advice agent's saved notes were added, changed or removed. The analyst's first attempt compares file listings from week to week, and a renamed file looks like one removal plus one addition.

With Claude Managed Agents memory stores (public beta), no comparison is needed. Each mutation to a memory, a text file in the store, creates an immutable memory version whose `operation` field names what happened:

| Call | `operation` |
| --- | --- |
| `memories.create` at a new path | `"created"` |
| `memories.update` changing `content`, `path` or both | `"modified"` |
| `memories.delete` | `"deleted"` |

A rename is an update to `path`, so it counts as `"modified"`, as does an agent's write to the mounted store. The field is also a list filter in the Python SDK:

```python
for v in client.beta.memory_stores.memory_versions.list(store.id, operation="deleted"):
    print(v.id)
```